**Q: Building a usage dashboard. Which per-token line items do I need for Claude Mythos 5, and at what rates?**

Track five rates, all quoted per million tokens (MTok):

| Line item | Claude Mythos 5 price |
| :---- | :---- |
| Input | $10 / MTok |
| Output | $50 / MTok |
| 5-minute cache write | $12.50 / MTok |
| 1-hour cache write | $20 / MTok |
| Cache read | $1 / MTok |

The last three come from prompt caching. Both kinds of cache write cost more than plain input, while a read costs a tenth of the input price on this model. An output token costs five times as much as an input token. These numbers belong to `claude-mythos-5`, which requires verification; cache read rates in particular differ by model, so store them per model in your dashboard.